# How to Calculate Social Media Metrics for a Performance Report

These steps follow the definitions in the performance-report skill, which belongs to the marketing plugin in Anthropic's knowledge-work-plugins repository.

1. **Record both audience counts.** Impressions are the number of times content was displayed. Reach is the number of unique users who saw it.
2. **Divide by reach for interaction.** Add likes, comments and shares, then divide by reach to get engagement rate, a measure of content resonance. Shares alone over reach give the share/repost rate, which shows virality and advocacy.
3. **Divide by impressions for clicks and views.** Link clicks over impressions is the social click-through rate. Views over impressions is the video view rate, which shows how well a video's hook works.
4. **Check whether viewers finish.** Completed views over total views is the video completion rate, a sign of video quality and length fit.
5. **Measure audience and competitive position.** Follower growth rate is net new followers over total followers per period. Social share of voice is your mentions over total category mentions, and it shows brand visibility against competitors.
6. **Do not look for social benchmark ranges in the skill.** Its "Metric Definitions and Benchmarks" reference defines and interprets metrics for email, social, paid advertising, SEO, content marketing and overall marketing/pipeline, but it supplies ranges for email only.
7. **Close with the plan.** The skill's report structure finishes with section eight, "Next Period Focus", where Claude sets out the top 3 priorities for the coming period, any tests or experiments to run, and the targets for key metrics.